API keys from an existing Anthropic organization don't carry over to Claude Models on Google Cloud (Anthropic managed), the Claude API run by Anthropic and reached through your Google Cloud project. Workspaces and Claude Console settings don't come along either. During the cutover to the new organization, you rebuild access by granting IAM roles on the Google Cloud project instead of creating API keys, and you recreate the workspaces and configuration you need.